A graduate student in computer security is puzzled by a scenario: an attacker breaks a harmful task into many small, innocent-looking questions. How would a filter that reads one question at a time notice?

Anthropic describes this gap when comparing its two forms of zero data retention (ZDR). To offer legacy ZDR safely, Anthropic historically relied on classifiers that screen individual requests for misuse. It says sophisticated attacks generally span multiple queries, so any single request might look harmless on its own.

Enterprise Frontier Safeguards (EFS) ZDR is the form that addresses this. Legacy ZDR and EFS ZDR share two defenses: Claude alignment and real-time classifiers. Only EFS ZDR adds automated safety monitoring, a layer that looks for patterns of misuse across many requests. In Anthropic's comparison, that layer detects an attack split across requests and creates a case for review.